The preparation stages of the measured search, a staged eval comparison of latency changes for a Claude API workload, finish before any candidate is compared. Stage one agrees the plan: the levers (latency changes) that are in, those that are out and why, the budget and the cost limit. Stage two runs the baseline, meaning the current setup, records five decision rules in writing, and prices the plan with the cost of the final re-run held back.